The `/pre-meeting` skill in Anthropic's Claude for Financial Advisors plugin builds a client review prep document for an advisor. One of its inputs is the estate platform, for example Wealth.com, from which Claude is told to pull the look-back report for the most recent filed tax year. That year is used whatever timeframe the review covers. The report gives the tax year, filing status, AGI (adjusted gross income), taxable income, federal and state tax, capital gains, dividends and deductions, along with the federal and state bracket tables.